Marketers forward promotional emails to a campaign review app, which has Claude open each link and describe the landing page. Two kinds of link keep failing: tracking links stuffed with parameters, and old `ftp://` links to brand assets.

The web fetch tool on the Claude API reports each with its own error code. A URL over the maximum length of 250 characters produces `url_too_long`. Invalid input, such as a malformed URL or a scheme other than HTTP or HTTPS, produces `invalid_tool_input`.

```json
{
  "type": "web_fetch_tool_result",
  "tool_use_id": "srvtoolu_a93jad",
  "content": {
    "type": "web_fetch_tool_result_error",
    "error_code": "url_too_long"
  }
}
```

These errors arrive in the body of a 200 response, and Claude continues the turn. Both concern the address itself, so the app can check links before sending them. It can ask for a shorter link when one passes 250 characters, and for an `http://` or `https://` address when the scheme differs.